Leo teaches astronomy and had Claude build a page for his evening stargazing course. The text was fine, but it sat on one flat color, and he began hunting for a way to make the page feel like a night sky.

Backgrounds are one of four design areas in the Claude Cookbook's frontend aesthetics prompt (October 2025, with example code on `claude-sonnet-5-5`). The instruction asks Claude for atmosphere and depth in place of solid colors, and it names three ways to get there:

```text
Backgrounds: Create atmosphere and depth rather than defaulting to solid colors. Layer CSS gradients, use geometric patterns, or add contextual effects that match the overall aesthetic.
```

Leo appends the prompt to his system prompt or CLAUDE.md file and asks for the page again. Gradients have one limit there: the same prompt lists purple gradients on white backgrounds as a clichéd scheme to avoid.